**Which causes should I run through for `authentication_error`? We call Claude through more than one platform.**

HTTP 401 `authentication_error` tells you the credential has a problem. With a Claude API key, typical examples are a key that is malformed, one that was revoked, and one that has expired.

The list grows with the platform:

- **Claude Platform on AWS:** the fault can also lie in your AWS credentials or in the SigV4 signature on the request.
- **Claude Models on Google Cloud (Anthropic managed):** your Google Cloud credentials can be the cause.

Check the message text too. If it begins `CORS requests are not allowed for this Organization`, the credential isn't at fault; a setting is blocking requests sent directly from a browser.